**How to start a team workspace with the ActVox plugin for Claude**

These steps use the ActVox plugin from the Claude marketplace, which lets Claude read and update the pages, tables, comments, files and assigned tasks in a shared ActVox workspace.

1. **Add the plugin and sign in.** The marketplace listing has an "Add to Claude" button. The plugin includes the ActVox connector, which connects to api.actvox.com. The permissions you grant at sign-in are the ones that apply to the reading and updating.

2. **Check the connection.** Run this command:

   ```
   /actvox-status
   ```

   It checks the ActVox connection and shows what the workspace holds. According to the listing, it changes no pages, tasks or comments, so you can use it to see the current contents before planning a structure.

3. **Start the setup interview.** Run:

   ```
   /actvox-setup
   ```

   The command asks you about how the team works and then proposes an ActVox workspace structure.

4. **Review the proposal and answer.** The command builds the structure only after you say yes.

The plugin also has a skill for this kind of work, actvox-team-setup. It is meant for a user who wants to set up or reorganize an ActVox workspace for a team, a project or a client, so it applies to an existing workspace as well as a new one. The skill concerns sections, a task board, a status page and ACTVOX.md. Like the command, it begins with an interview, and it follows that with a proposal for an exact structure.